Every quarter, an operations analyst exports four versions of the same portfolio report: one for the partner who wants totals, one for the colleague who follows individual stocks, and two more for follow-up questions. An interactive artifact from Claude can replace that pile. An artifact is a deliverable that Claude generates, such as a portfolio dashboard, and it can be shared with other members of her organization. Because the dashboard is interactive, stakeholders explore the data themselves without needing multiple static reports. After Claude has retrieved and analyzed the holdings' data, she asks it to "Create an interactive artifact" with a portfolio summary and position cards, and adds "Include drill-down capability for each holding to see detailed performance metrics." She then shares the one artifact with her colleagues.